A saved key, or any credential other than the proxy's cloud identity, has to be limited by its own permissions, because the cloud call blocks of the self-hosted Agent Proxy for Claude Code mostly don't apply to it. The one exception concerns copies: an S3 or Cloud Storage copy made with such a credential can fail. That happens when the environment variable `SELF_HOSTED_AGENT_PROXY_BLOCK_DANGEROUS_CLOUD_CALLS` holds `all` or includes the `storage` type.